**Q: If I ask Email Design & Copy - Automations.app to check my email, it sends a test message as part of the check, right?**

No. The reviewing skill in the Email Design & Copy - Automations.app plugin, `qa-email-html`, does its work "without sending anything," according to the Claude marketplace listing. It reviews the email HTML itself. The checks cover responsive layout, Outlook fallbacks, accessibility, broken or unsafe links, asset handling, copy consistency, the preheader and marketing footer readiness. That list spans technical matters, such as links and layout, and content matters, such as whether the copy is consistent and the footer is ready for a marketing email.